# Decision guide: reading, changing, archiving or deleting one item in the Claude API's beta Vaults API

The Claude API's beta Vaults API works with vaults and with the credentials inside them. When the target is one existing item, two questions settle which endpoint to call.

**Question 1: is the target a vault or a credential?**

- A vault is addressed at `/v1/vaults/{vault_id}`.
- A credential needs two identifiers and is addressed at `/v1/vaults/{vault_id}/credentials/{credential_id}`.

**Question 2: what should happen to it?**

*To read it,* send GET. `GET /v1/vaults/{vault_id}` retrieves a vault, and `GET /v1/vaults/{vault_id}/credentials/{credential_id}` retrieves a credential.

*To change it,* send POST to the item's own path. `POST /v1/vaults/{vault_id}` updates a vault, and `POST /v1/vaults/{vault_id}/credentials/{credential_id}` updates a credential. POST is the update method for both resources.

*To archive it,* send POST with `/archive` appended. The vault form is `POST /v1/vaults/{vault_id}/archive`, and the credential form is `POST /v1/vaults/{vault_id}/credentials/{credential_id}/archive`.

*To delete it,* send DELETE to the item's own path: `DELETE /v1/vaults/{vault_id}` for a vault, or `DELETE /v1/vaults/{vault_id}/credentials/{credential_id}` for a credential.

**Two pairs that are easy to confuse**

Archive and delete are distinct operations for vaults and for credentials alike. They differ in method (POST against DELETE) and in path (archive adds a segment, delete does not).

Update and archive both use POST. A POST that stops at the identifier is an update, and a POST that continues to `/archive` is an archive request.